**Q: Our company is on the Claude Team plan, and I'm drafting a note telling everyone that Haiku 4.5 is gone. Anything I should add?**

Hold the note, since the change doesn't apply to your plan. The removal of Claude Haiku 4.5 from the model selector on October 29, 2026 didn't affect Team or Enterprise plans, and Haiku 4.5 is still available on both.

The plans that lost it were Free, Pro, and Max. On those, Anthropic removed Haiku 4.5 from the model selector in chat, Claude Cowork, and Claude Design, including Claude Desktop and Claude Mobile, and replaced it with Claude Haiku 5.5. A coworker who also has a separate Free, Pro, or Max account will see the removal in that account.